Blocking one connector for a custom role while allowing another is possible on Claude Enterprise plans, and the control reaches down to individual connector tools. For example, a role could set Google Drive to Always allow and Slack to Blocked. A third value, Always ask, is the current name for what used to be labeled Needs approval. When no such detail is needed, a single value can cover all connectors. Admins make these choices while configuring connectors on the role editor's Connectors tab.